**Can I save the refresh token once at login and keep reusing it? That's how my last provider worked, but now I'm adding sign-in with Claude.**

That won't work. In signing in with Claude, a Beta Service, each refresh replaces the token. The `refresh_token` in the response takes over, and the old one stops working with no grace period. Store the new value after every refresh and use it for the next one.

Two habits follow from this. Send one refresh at a time. And once a response has replaced a `refresh_token`, never send the old one again, because doing so might also end your newest tokens.